The RTMS lifecycle-flow document (`skills/rtms/concepts/lifecycle-flow.md`) belongs to the Zoom plugin, a partner-built Claude plugin in the anthropics/knowledge-work-plugins GitHub repository. RTMS streams media from a Zoom meeting, webinar or Video SDK session to an app over WebSockets, and the document traces the whole path from the start of the meeting, webinar or session to that stream. Its stages are the webhook from Zoom, the signaling WebSocket handshake, the media WebSocket handshake, the Client Ready message, incoming media data, heartbeat replies and the final cleanup.